**Textbook passage: the reach of a control on Claude Platform**

A useful question about any setting is how far it extends. Four features from August 2026 illustrate four different answers.

The narrowest reach is a single session. Beginning August 7, 2026, a Claude Managed Agents session that mounts a GitHub repository finds the skills stored in the repository's root `.claude/skills` directory on its own. The discovery runs when the session starts, and the agent has those skills for that session.

A setting can also belong to an agent while allowing exceptions. `inference_geo`, added to Claude Managed Agents the same day as a data residency control, specifies where model inference runs. A developer places it inside the `model` object when creating the agent, and an individual session may override it.

Some settings are defined once and applied repeatedly. Also from August 7, 2026, a Claude Managed Agents deployment accepts the budget that sessions accept: a hard spending cap, stated in cents ("500" equals $5) and priced at public list rates. The deployment gives that budget to each session it starts.

The widest reach spans several products. Inference hooks, in beta for Claude Enterprise organizations as of August 5, 2026, route each governed prompt from claude.ai, Cowork and Claude Code to the organization's AI security server. The prompt is held, and inference does not proceed until the server returns an allow or deny verdict. These requests carry a signature, the handling of failures can be configured, and the compliance Activity Feed records every denial.